# Code review: sender checks in a chat bridge for Claude Code

**Context.** The pull request adds a TypeScript channel, meaning an MCP server that forwards chat messages into a Claude Code session with `mcp.notification()`. Channels are a research preview feature that Team and Enterprise organizations must explicitly enable.

**Comment on the first commit: no gate.** Every incoming message is emitted straight to the session. That makes the channel a prompt injection vector, since whoever can reach the endpoint gets their text in front of Claude. Any channel that listens to a chat platform or a public endpoint needs a real check on the sender, and the check has to run before anything is emitted.

**Comment on the second commit: wrong identifier.** The revision adds an allowlist but tests the conversation:

```ts
if (!allowed.has(message.chat.id)) {
  return
}
```

`message.chat.id` names the chat or room, not the person who wrote the message. In a group chat the room and the sender are different values. Once a group is on the list, every member of that group can inject messages into the session, including people nobody approved.

**Requested change.** Load the list once, compare the sender's identity, and drop everything else without a response:

```ts
const allowed = new Set(loadAllowlist())  // from your access.json or equivalent

// inside your message handler, before emitting:
if (!allowed.has(message.from.id)) {  // sender, not room
  return  // drop silently
}
await mcp.notification({ ... })
```

`loadAllowlist()` is a function you write yourself, reading from `access.json` or whatever store holds your approved senders. Keep the early `return` above the `mcp.notification()` call so that a rejected message never becomes a channel event.